A workload on Claude Haiku 5.5 that generates 900,000 output tokens per minute does not fit the Claude API's Start tier, which allows 400,000 output and 2,000,000 input tokens per minute. Scale would cover it, with 2,000,000 output and 10,000,000 input. The same figures hold for Haiku 4.5, Sonnet 5.6/5.5, Sonnet 5, Sonnet 4.6, Opus 5.6/5.5, Opus 5, and Opus 4.x, each group counted separately. The lowest tier that fits offers 1,000,000 output and 5,000,000 input tokens per minute, and that is the Build tier.